A university department's operations manager has to explain to a skeptical director why a change to the staff's Claude setup is worth anyone's attention. He wants Anthropic's own reasoning so he can report it accurately. The on-demand webinar "Unified Claude: What it means for admins" states that position. Unified Claude is the webinar's term for Chat and Cowork coming together into one Claude experience across web, desktop, and mobile. Anthropic makes three claims about it: one unified Claude is simpler for a team, it makes it easier for end users to use Claude for work, and it is easier for admins to govern. The manager can pass these along as Anthropic's claims, and the webinar is where Anthropic's team explains why it holds them, covering both the end-user side and the governance side.